An engineering director has read too many security summaries that call coverage "thorough" without saying what was examined. Before approving time for a review of a proxy's settings, she asks what the results will actually contain.

The Configuration Interaction Audit in the Claude Security plugin for Claude Code, stage 3 of the attack-surface-analysis skill, instructs Claude to "Report numbers, not adjectives." The report counts options inventoried and the security-relevant subset. It counts enforcement points (code locations where a security check executes) analyzed out of the total found. It gives the interaction-map connections, pairs and triples analyzed, and the known combinations recorded as covered. Findings are counted per class and consequence, each with its minimal-set size, the smallest number of options that together produce the effect.